`api_key_ids[]=apikey_...` selects every request that the named key authenticated in Claude's Usage and Cost Analytics API (beta), no matter which identity receives the attribution. The same ID passed as `actor_ids[]=apikey_...` selects less: only requests whose actor, the identity a request is attributed to, is the key itself. An empty entry extends the key filter to usage that involved no API key. This query covers one key plus that keyless usage:

```text
GET /v1/organizations/analytics/usage?starting_at=2026-09-01T00:00:00Z&ending_at=2026-09-08T00:00:00Z&api_key_ids[]=apikey_01Rj2N8SVvo6BePZj99NhmiT&api_key_ids[]=
```